**Keyboard shortcuts for reopening and starting Claude conversations in VS Code**

After closing a Claude session tab by mistake, press Cmd/Ctrl+Shift+T to bring back the last one closed. The Claude Code VS Code extension offers this without setup, through `claudeCode.enableReopenClosedSessionShortcut`. Beginning a fresh conversation with Cmd/Ctrl+N is different, because that shortcut is disabled until you opt in. To activate it, switch on `claudeCode.enableNewConversationShortcut` in VS Code's settings.